The gap-surfacer skill in Anthropic's regulatory-legal plugin (claude-for-legal repository) gives Claude instructions for missed dates. When a compliance gap's due date has passed, Claude flags it overdue in the report and previews a Slack DM that waits for confirmation; a gap resting on an unverified rule is never classified as Overdue. When a `comment-decision` deadline has passed with no comment filed, Claude likewise flags it and previews a DM, and also asks the owner to update the item, with a note, to `risk-accepted` (deliberate no-comment) or `closed` (comment filed).